**When TodoWrite and the Task tools are missing from a session**

A TypeScript Claude Agent SDK session on a model outside Haiku 4.5, Sonnet 4.0–4.6, Opus 4.0–4.7 and Claude 3.x does not get task tracking by default, following a change in version 0.3.268. The fix is to name the tools in the `tools` or `allowedTools` option. The five affected tools are TodoWrite, TaskList, TaskUpdate, TaskGet and TaskCreate, which remained defaults on the listed models only.